**Questions and answers on owned channels in the campaign-plan skill**

The campaign-plan skill in Anthropic's marketing plugin lists five owned channels and gives publishing cadences for most of them.

*Which owned channel takes the least effort?*
Email does, at low-medium. The skill recommends it for nurture, retention and announcements, and measures it by open rate, click-through rate (CTR) and conversions. A newsletter goes out weekly or bi-weekly for most audiences.

*What is a blog or website best for?*
It suits search engine optimization (SEO), thought leadership and education, at medium effort. Its typical metrics are traffic, time on page and conversions. The suggested pace is 1-4 posts per week, depending on team size and goals.

*How is organic social treated?*
Organic social is also medium effort and serves awareness, community and brand building. Engagement, reach and follower growth are the metrics. The social media cadence is 3-7 posts per week on each platform, and it varies by platform.

*Which owned channels are high effort?*
Webinars and podcasts are. Webinars fit education, lead generation and product demos, and they are measured by registrations, attendance and pipeline. They run monthly or quarterly, depending on resources. Podcasts fit thought leadership and brand awareness, with downloads and subscriber growth as metrics. The cadence guidelines give no frequency for podcasts.

*How does paid activity differ in rhythm?*
Owned channels are given a frequency per week, month or quarter. Paid campaigns instead run continuously during the campaign window, and the skill advises refreshing their creative every 2-4 weeks.